**Can a reasoning trace serve as a word-for-word record?**

An insurance quoting tool runs on `claude-opus-5-6` through the Claude API. Its developer wants to label the reasoning text beside each quote "exact transcript of the model's thoughts." That label would be wrong.

The text comes from a thinking block, the part of a response that reports on thinking, which is the work Claude does before it answers. What the block holds is a summary. Claude produces its full thinking, and a different model then writes the summary from it. The summary keeps the key ideas, so it suits a reviewer who wants to follow the main line of reasoning behind a quote. It is not the raw thinking, though, and no `display` value changes that. An accurate label for the panel is "summary of Claude's reasoning."